**"No API provider at all" in Claude Code**

When an organization's managed settings leave Claude Code with no permitted API provider, it reports that it cannot start, and the text in parentheses gives the reason. For a list with no entries, the message is:

```text
Your organization's managed settings allow Claude Code to use no API provider at all (allowedProviders is an empty list), so it cannot start on this machine.
```

If entries exist but none is recognized, the parentheses hold `allowedProviders lists only unrecognized entries` instead. In both cases the setting responsible is the managed `allowedProviders` list.